Picking your bucket under **Safety Case and Transcript storage** on a workspace's Data retention page and then clicking **Save** corrects one specific result of the Enterprise Frontier Safeguards setup check. That setting determines where Anthropic sends Transcripts and Safety Cases. On Claude Platform on AWS, where the feature is in beta, take this step in the Claude Console when the workspace's **Cases, transcripts** entry reads **Not copied to your storage**.